Turning one Sonos speaker down, or muting a whole group of them, can be done from Claude. "Set volume and mute on a speaker or group" is how the capability is described in the Claude marketplace. Four tool names cover volume: a pair that adjusts it (`adjust_player_volume`, `adjust_group_volume`) and a pair that gets it (`get_player_volume`, `get_group_volume`). They belong to the Sonos plugin for Claude.